A tabletop for five simultaneous incidents is an incident response exercise recommended in Anthropic's post "Preparing your security program for AI-accelerated offense." It supposes that five incidents hit in the same week. The standard exercise assumes that one critical CVE (Common Vulnerability and Exposure) with a working exploit hits on a Monday, and Anthropic says this might be unwise given the improved AI capabilities it is seeing. The five-incident version is meant to truly stress-test a team's responses.